A founder is building a scheduling tool for private tutors, and each tutor should connect their own Zoom account to it. For apps that act on behalf of users, the zoom-oauth skill in the partner-built Zoom plugin (anthropics/knowledge-work-plugins) describes User Authorization, known as the authorization code flow.

The app starts by redirecting the tutor to Zoom with its Client ID and the address to return to:

```
https://zoom.us/oauth/authorize?response_type=code&client_id={CLIENT_ID}&redirect_uri={REDIRECT_URI}
```

The tutor signs in and grants permission. Zoom then redirects to `redirect_uri` and puts the authorization code in a query parameter named `code`:

```
https://example.com/?code={AUTHORIZATION_CODE}
```

The tool reads that value, because it is what the app exchanges for tokens in the following step of the flow.